**Unpacking an archive of reports and building a slide deck**

Picture a compressed folder of PDFs and spreadsheets that should become a presentation. Claude can extract it with unzip, unrar or 7zip, search it with rg (ripgrep) or fd, and use bc or sqlite from the shell. On the Python side it has pypdf, pdfplumber, pypdfium2, pdf2image, pdfkit, tabula-py, reportlab[pycairo] and Img2pdf, plus openpyxl, xlrd, xlsxwriter, pyarrow, pillow, python-docx and python-pptx. All of these come with the container of the Claude API code execution tool.